**Two real bugs behind a test-data requirement**

A case-sensitive glob (filename pattern) once reported "already clear", and that message sent admins to a folder-wide wipe. Another bug involved cross-app blast radius. Both were caught by the shape of the test data: IDs in a mix of uppercase and lowercase, and no fewer than two add-in IDs spread over two Office apps. For that reason, the `verify` skill in Anthropic's claude-for-msft-365-install plugin asks testers to seed the fake `$HOME` sandbox with both properties.